# Briefing: What Omitted Fields Mean in Managed Agents Tools

Several optional fields in Anthropic's beta Managed Agents API have a defined behavior when they are left out. One belongs to toolset configuration, and the others belong to the inputs of tools in the `agent_toolset_20260401` toolset.

**`enabled` defaults to true.** `BetaManagedAgentsAgentToolsetDefaultConfigParams` sets the default configuration for every tool in a toolset. Its two fields, `enabled` and `permission_policy`, are both optional. `enabled` governs whether tools are enabled and available to Claude by default, so leaving it unspecified keeps them available.

**`timeout_ms` defaults to the runner-wide tool timeout.** The `bash` tool accepts this field as a time limit for a single call, measured in milliseconds, with a minimum of 0. Omitting it and setting it to zero have the same effect.

**`path` defaults to the runner's working directory.** Both search tools, `glob` and `grep`, take an optional `path` that names the directory root to search under. With no `path`, each searches from the working directory.

**`view_range` defaults to the entire file.** The `read` tool returns everything in the file unless it receives a range. A range is an array of exactly two numbers, `[start_line, end_line]`, which is 1-indexed and inclusive, so `[1, 5]` covers the first five lines. An `end_line` that is 0 or negative extends the range to the end of the file, as in this input:

```json
{ "file_path": "notes.txt", "view_range": [20, -1] }
```